**Claude's thinking settings for case reviews**

Claude's thinking settings can be adjusted to let Claude think longer. In consulting case practice, this is useful when a learner wants thorough feedback on a complex recommendation. The adjustment is made before asking for the review, and the result is deeper analysis of the recommendation's logic along with more nuanced suggestions.